Adding or dropping an event from what a Zoom app receives over WebSockets involves no waiting period, by the account of the Zoom plugin, a partner-built Claude plugin in the knowledge-work-plugins repository. Its event reference says edits apply right away and can be made whenever needed. The setting in question is the app's WebSocket event subscription in the Zoom Marketplace.